**Something to read while a renovation estimate is prepared**

Homeowners describe a kitchen remodel in a contractor's web app and wait for Claude's rough breakdown of the work. During the wait they see an animated hammer. Some of them refresh the page, assuming it froze. The developer would prefer to show what is being weighed, such as cabinets, wiring and flooring, and then present the breakdown.

Streaming thinking summaries on the Claude API matches that order. The application displays a summary of Claude's thinking as it arrives, and the answer is displayed afterward. What the homeowner reads first is a summary of the thinking. In the app, it can fill a panel where the hammer used to be, with the estimate appearing below once the answer comes. Anthropic's thinking example "Streaming thinking summaries" shows this sequence with a sample and its result.